**A token endpoint that needs no client authentication**

An authorization server that insists on client authentication won't work with Claude Tag's federated agent access, since the request carries no client secret and no `client_id`. What arrives at the token endpoint is a form-encoded `POST` marked `Accept: application/json`, holding Claude's identity token in the `assertion` field along with `resource` and `scope` when those were configured. The endpoint must accept this as the grant `grant_type=urn:ietf:params:oauth:grant-type:jwt-bearer`.